**Code review not repeated — earlier findings still open** is a title of the **Claude Code Review** check run on GitHub, showing that Claude's managed Code Review service kept an earlier result after your push. To start a new review, push a fix for an open Important finding (a bug to fix before merging), or resolve its thread and push again. If Claude Approvals reopens the thread, the title stays after your next push. In that case, push a fix, or ask someone whose resolve counts to resolve it, then push again.